Agent-as-tool, remote-agent, and supervisor/sub-agent are three patterns among the agent-backed use cases being studied in the Model Context Protocol (MCP) community. The question behind the study is whether Tasks should be complemented by an Agents Extension, a possible addition whose need has yet to be determined. That evaluation belongs to the MCP Agents Interest Group, while Tasks itself is owned by the Tasks and Events WG (Working Group).